# Design note: per-model and global auto-compact windows in Claude Code settings

Claude Code lets users control when a conversation is compacted through the auto-compact window, and settings files can hold that value at two levels.

The broad level is the top-level `autoCompactWindow` key. A line such as `"autoCompactWindow": 200000` in `~/.claude/settings.json` applies to every model.

The narrow level is `modelSettings`. When a user runs `/autocompact 500k`, Claude Code records the size in user settings under whichever model is active, applies it to the session at once, and reuses it in later sessions on that model. Inside one file, the narrow entry wins for its model and the top-level key covers the rest. A user can therefore keep 200,000 as a general value and give one model a different window.

This split dates from v2.1.288. In earlier versions, `/autocompact` wrote its value to the top-level `autoCompactWindow`, so a single run of the command set the window for all models.

Scope priority sits above both levels. If managed settings, or another scope of higher priority, specify a window for the model or for every model, `/autocompact` still saves the user's value, but the session stays with the higher scope's window, and the command states this.

Resetting uses the keyword `auto`:

```text
/autocompact auto
```

It returns the current model to the window tuned for it. It also clears the size saved for that model on the user's claude.ai account, which most cloud sessions would otherwise use.